The `profile activate` subcommand of Claude's `ant` CLI restores the active profile after admin work, provided you have another profile (stored sign-in) besides the admin one. Switch to whichever was active before you signed in. The admin credential remains on disk afterward, so log that profile out if your next admin session won't need it:

```bash
# If default was active before the admin sign-in:
ant profile activate default
ant auth logout --profile admin
```

With no other profile to return to, run `ant auth logout --all` so that the admin profile doesn't stay active.